An error status from the Claude API still surfaces as an exception when you ask the Anthropic TypeScript SDK for raw response data. The thrown value is an `APIError`, whose `status` and `headers` properties carry the response's status and headers. Code that reads raw responses therefore needs to handle that error. The rule covers both raw-response methods: `.asResponse()`, which leaves the body unread, and `.withResponse()`, which also returns parsed data.